**Does a null `programs.efs` mean Anthropic declined my customer?**

*My code treats a `null` EFS status as "declined" and tells the customer so. Is that safe?*

No, change that logic. `programs.efs` (`Programs.Efs` in C# and Go) is the customer's Enterprise Frontier Safeguards (EFS) status on their user profile. It is `null` when your organization isn't set up for programs or when the customer isn't marked as eligible. The empty value appears as `None` in Python and Rust, `nil` in Ruby, and `Optional.empty()` in Java.

A `null` value tells you nothing either way about whether Anthropic declined the user profile. For a user profile that has been marked, a decline normally reads `rejected`, so that is the value to look for.